A developer who hits a bug while driving Claude with Apple's `LanguageModelSession` in Swift, or who has feedback on that integration, can report it by opening an issue. Triage and follow-up happen on a best-effort basis. The place to file is the GitHub repository anthropics/ClaudeForFoundationModels, home of the Claude for Foundation Models package, which is in beta and provided as is.